**Using Code Review's outcome in a condition or as advice**

A team writing a Claude Approvals policy may want the result of Code Review to drive a rule, or may want it run without deciding anything. The first need is met by reading the result in a condition, and any condition in the policy can do that. The second is met by a listing under `advisory`. In both placements the name to write is `claude/code_review`, a classifier that Anthropic includes with the Claude Approvals public beta for Team and Enterprise organizations.